**Two records in our claude-for-manufacturing downtime log both have an advisory diagnosis. One's waiting on a tech and the other came from a demo. Does the record distinguish them?**

It does, through the required `technician_step` enum, which tracks the pause for the technician in Chain 4 (breakdown to next report). The value `confirmed` means that the technician came back and confirmed or corrected the cause. The value `pending` means that the chain paused and is waiting. The value `skipped` means that no technician step happened, as in a test, a demo, or a record folded in straight away. Your first record would be `pending` and the demo record `skipped`. The field says why a diagnosis is still advice, and the report and the dashboard state which case applies.